# How Claude for Government is organized and administered

Claude for Government arranges an agency in three layers. The top layer is the tenant, which is the agency's deployment. A tenant contains organizations, and every organization contains its own users, seats, and settings. Responsibility follows the same shape: tenant administrators manage the tenant as a whole, while owners manage the organization they belong to.

Administration happens in the web portal, a site opened in a browser. The portal is distinct from Claude Desktop and the other Claude apps, which are where members actually use Claude. To reach it, an administrator types the agency's Claude for Government address with `/gateway` added at the end, enters a work email, and selects **Continue**. The agency's usual sign-in page opens next. Once signed in, the administrator acknowledges the system-use notification.

The portal has three views, and links in the footer move between them:

- The **admin view** is where an owner manages an organization.
- The **account view** shows the signed-in person's own account, usage, and sessions. The footer links call it the user view, so **Switch to user view** opens it and **Switch to admin view** returns from it.
- The **tenant view** is for tenant administrators, who get an additional link, **Switch to tenant view**.

The tenant view spans all of the tenant's organizations. Selecting the name of one of them opens that organization's admin view, so a tenant administrator can move from the whole deployment down to a single organization. The tenant view also has a **Readiness** page, which reports what is blocking each organization and points to where the problem can be fixed.